**Q: On WSL I passed `--add-dir` a folder that doesn't exist yet, figuring my setup command would create it. The command fails in the sandbox as though the folder were already there. What's going on?**

The folder may well be there already. Claude Code 2.1.326 (November 16, 2026) changed the Bash sandbox on Linux and WSL to create some missing `--add-dir` folders before each sandboxed command runs.

A command that expects to create such a folder itself can then go wrong in three ways: it can fail, it can skip the step, or its output can land inside the folder that the sandbox made. Check for all three, since a skip or a misplaced result is easier to miss than a failure.